**Using `CLAUDE_CONFIG_DIR` for more than one account**

`CLAUDE_CONFIG_DIR`, the environment variable that overrides Claude Code's configuration directory (default `~/.claude`), is useful for running multiple accounts side by side. Each account gets a directory of its own, holding its settings, session history, and plugins. A shell alias selects the directory at launch:

```bash
alias claude-work='CLAUDE_CONFIG_DIR=~/.claude-work claude'
```

Typing `claude-work` then starts Claude Code with `~/.claude-work` as its configuration directory. The variable is ignored in project and local settings.